Enabling a beta on a Claude Message Batch, a group of Messages API requests run asynchronously, takes three choices in Go. Send the batch through the beta service, `client.Beta.Messages.Batches`. Describe it with the beta creation struct, `anthropic.BetaMessageBatchNewParams`. Then write the beta names into a slice of `anthropic.AnthropicBeta` and assign that slice to the field named `Betas`.

```go
// betas is a []anthropic.AnthropicBeta holding the beta names.
// requests is a []anthropic.BetaMessageBatchNewParamsRequest.
batch, err := client.Beta.Messages.Batches.New(ctx, anthropic.BetaMessageBatchNewParams{
    Betas:    betas,
    Requests: requests,
})
```